**Tracing one click: from a "Summarize" button to the Claude API**

Follow a single request through a web app built on the Claude API, and watch two things at each hop: the credential and the `Origin` header.

**Hop 1: browser to back end.** A user clicks the button, and the front end calls the app's own back end. The browser adds an `Origin` header, as browsers do. No Claude credential travels on this hop. It stays out of the front end because a credential in a webpage's code is readable by anyone using the page.

**Hop 2: back end to Claude.** The back end holds the credential and makes the call. How it builds this call decides how the API classifies it.

*Built as a new request.* Server-side HTTP clients normally send no `Origin` header, so the API's browser rules have nothing to act on. The request doesn't need `anthropic-dangerous-direct-browser-access: true`, and the organization or workspace settings that block browser requests leave it alone.

*Forwarded as it arrived.* The browser's `Origin` header comes along. The API then treats the request as a browser request even though a server sent it. It is accepted only with `anthropic-dangerous-direct-browser-access: true`, and a blocking setting rejects it even with that header.

The physical sender is the same machine in both versions, and so is the credential. The difference is the `Origin` header, since both the header rule and the block apply only to requests that include it. A back end that handles browser traffic should therefore take what it needs from the incoming request and create its own request to the Claude API.